**How the HTML report relates to the status table**

The HTML report in `/claude-api hillclimb` is the visual companion to the status table. The status table is the per-round record kept at the top of `narrative.md`, with one row per round of the eval loop. The report is regenerated every round alongside that table so the user can drill into the results visually. It does not take the table's place: the claude-api skill keeps both current as rounds accumulate. The report builder produces it from the flow directory, `.claude/hillclimb/<flow>/`.